**Two reviewers by default, security for the review rules**

A CTO, Miriam, wants two people on changes across the company, an experimental repository left alone, and a security team member on edits to review rules. A Claude Approvals organization policy, kept in the config repository `claude-config`, expresses this:

```yaml
# .claude/approvals.yml, in claude-config
version: 1
mode: observe  # Remove this line to begin enforcement
rules:
  - purpose: "By default, a change takes two people."
    paths: ["org:**", "!org:sandbox/**"]
    verdict: { claude: comments, seats: 2 }
  - purpose: "A change to the review rules takes someone from security."
    paths: ["org:**/.claude/**", "org:**/REVIEW.md", "!org:sandbox/**"]
    nested: inherit
    verdict: { claude: comments, seats: [{ count: 1, from: [acme/security, "!pr/authors"] }] }
```

Both rules skip `sandbox`. The first is only a default, which a repository's own applicable rule with a `verdict` replaces. The second, marked `nested: inherit`, has to be met alongside repository rules, and needs someone from `acme/security` who isn't a known author. The rules apply only in repositories that have the Claude GitHub App installed.